**Migration Note: Success Criteria When Claude Replaces an Existing Ticket Router**

A support organization that moves from automated rules or a traditional ML classifier to Claude has to decide which metrics carry over and which to add.

**Metrics that carry over.** One group of criteria might be useful regardless of whether an LLM is involved. Routing accuracy, rerouting rate and cost per ticket are members. Because they describe the support operation, they can be recorded for the old router and again for the new one.

Two of them are defined as a change after the new routing system goes live. Agent productivity, tracked as tickets resolved per agent per day or per hour, should rise by 10–20 percent. Average cost to resolve a ticket is something many organizations aim to lower by 10–15 percent, with the caution that cost benchmarks vary widely. As an invented illustration, an agent who resolved 30 tickets a day before the switch would meet the productivity aim at 33 to 36 a day.

**Metrics to add.** The second group holds the standard criteria for routing with an LLM, among them classification consistency, edge case handling and explainability score. Adaptation speed also belongs here, and it matters if your categories change. To test it, bring in new ticket types and see how quickly accuracy on them becomes satisfactory, for example above 90 percent. The aim is to adapt within 50–100 sample tickets.

**Who decides.** Engineers should settle the list together with the support team. Each criterion needs to be measurable, with its benchmark, threshold and goal written down.